A `max_tokens` ceiling of 300,000 is available to requests sent through Claude's asynchronous Message Batches API, as a beta and on supported models (not Claude Opus 5.6 or Claude Sonnet 5.6). A Go developer who needs outputs that long uses the `client.Beta.Messages.Batches` service and adds one entry to the batch's creation parameters:

```go
anthropic.BetaMessageBatchNewParams{
    Betas: []anthropic.AnthropicBeta{"output-300k-2026-03-24"},
}
```

The entry that unlocks the higher cap is the beta name `output-300k-2026-03-24`.